**I'm pretty new to Form.io. I want an email to go out and a webhook to fire from my forms, and I've added the Form.io plugin to Claude. Is there anything in it that knows how to set that up?**

Yes, the formio-actions skill is the part you want. In Form.io, "actions" are the server-side behavior layer, and they are what power email notifications and webhooks. Actions also drive authentication, role assignment and form-to-form saves. The Form.io plugin's listing in the Claude marketplace describes formio-actions as a "deep reference" for configuring these actions, so both of your needs fall within its five named areas.